**Parent organization** is the term for the single organization in a Claude Enterprise tenant that centralizes identity, SSO and SCIM for every workload organization beneath it. Those workload organizations are its **linked organizations**. The parent holds no workloads, no Claude API keys and no Admin API keys, and it is not shown in Claude Console (`platform.claude.com`). Compliance Access Keys for the Compliance API are created under **Organization settings** in claude.ai, and Claude Console is the wrong place to look.